**`any` vs `tool` in `tool_choice`: what's the difference?**

Who chooses the tool. Both are types of the Claude API's `tool_choice` parameter that force tool use, meaning Claude calls a tool even when it could have answered directly. With `{"type": "tool", "name": "send_email"}`, you name the tool and Claude must call that one. With `{"type": "any"}`, Claude must call one of your tools and picks which.

The same restrictions cover both. Forcing returns an error with manual extended thinking (`thinking: {type: "enabled"}`). It also needs a model that accepts forced tool use, such as Claude Opus 5. Claude Fable 5.2 and 5.1, Mythos 5.2 and 5.1, Opus 5.6 and 5.5, and Sonnet 5.6 and 5.5 return a 400 error for either type.